**Two things are pending in my Managed Agents session: one MCP call and one custom tool call. If I allow the first, does the second go through as well?**

No, each one needs its own answer. In Claude Managed Agents, every tool-use event with `evaluated_permission === 'ask'` takes a separate `user.tool_confirmation`, sent through `client.beta.sessions.events.send()` with that event's `id`. In TypeScript, where `pending` is your own list of those events and `approve()` is your own decision function:

```ts
for (const event of pending) {
  await client.beta.sessions.events.send(session.id, {
    events: [{
      type: 'user.tool_confirmation',
      tool_use_id: event.id,
      result: (await approve(event)) ? 'allow' : 'deny',
    }],
  })
}
```

The custom tool call has one more step. Allowing an `agent.custom_tool_use` call grants permission but does not execute it; your client must still run that tool itself.